**Our app uses `Converse`. Is that the same endpoint as Claude's Messages API on Bedrock?**

*I thought Bedrock had one endpoint for everything.*

There are two, and the API style decides which one you use. `Converse`, along with `InvokeModel`, is served on the `bedrock-runtime` endpoint, under the name Claude on Amazon Bedrock. The Messages API is served on the `bedrock-mantle` endpoint at this path:

```
/anthropic/v1/messages
```

That offering is called Claude in Amazon Bedrock, and it runs on AWS-managed infrastructure. The names differ by one word ("on" versus "in"), so the endpoint name is the easier label to check. Your app talks to `bedrock-runtime` today, and Messages API calls would go to `bedrock-mantle`.